**Speeda connector: company and KPI lookup tools**

The Speeda connector in Claude's marketplace, which brings Speeda's business intelligence into AI apps and tools, includes nine tools for looking up companies and their KPIs (key performance indicators):

- `bulk_lookup_companies`
- `bulk_lookup_kpis`
- `fetch_single_company`
- `fetch_kpis_by_single_company`
- `fetch_company_report`
- `get_company`
- `get_company_industries`
- `get_company_issues`
- `get_company_issue_by_id`

These nine are part of a longer tool list on the Speeda page, which also covers financial data, disclosures and industry research.